**Worked example: two date questions, two different verdicts**

In the Claude Cookbook's Retrieval Augmented Generation (RAG) guide of July 2, 2024, a judge model checks each Generated Answer from the RAG system against a reference Correct Answer. Claude 3 Haiku wrote the answers in the recorded run and Claude 3.5 Sonnet judged them. Every ruling comes wrapped in `<content>` tags, with the reasoning in `<explanation>` and a true or false value in `<is_correct>`. Two consecutive questions about 2024 launch dates received opposite rulings.

**Question 34: general availability.** The reference gave two dates for two releases. Tool use became generally available on May 30, 2024, and Claude 3.5 Sonnet on June 20, 2024. The Generated Answer placed both on June 20. Collapsing separate releases into one date was a critical factual error in the judge's view:

```
<is_correct>false</is_correct>
```

**Question 35: regional launches.** The reference said that Anthropic launched Claude.ai and the Claude iOS app in Europe in May 2024, then in Canada in June 2024. The Generated Answer kept that order and added specific days, May 13 and June 5. The judge found the sequence and the months consistent with the reference:

```
<is_correct>true</is_correct>
```

Both generated answers differed from their references, but in different ways. The second supplied more detail while leaving the critical information intact, Europe first and Canada second. The first contradicted the reference on when tool use arrived. Claude 3.5 Sonnet applied this distinction to other questions in the run as well: changes in wording, formatting or level of detail passed, and missing or contradicted critical facts failed.